**Our repo has permission rules in `.claude/settings.json`. I assume the cloud threads in my Claude Code project obey them?**

They don't. In Claude Code Projects, which is in public beta, each task runs in a thread, and a cloud thread (one that runs as a cloud session and not on your computer) doesn't read permission rules from a repository's `.claude/settings.json`. The rules you committed there have no effect on it.

Two things govern a cloud thread's tool calls instead. The first is auto mode: threads run in it whenever it's available, which means most tool calls go through without a prompt. The second is your own approvals. When a thread does need one, the prompt appears inside that thread, and the thread waits for your answer there.